**A handoff conversation: three strings that Claude CMEK depends on**

Priya is an Organization Admin on Claude Platform. Tomas runs the company's Google Cloud KMS keys. They are setting up a customer-managed encryption key (CMEK), a Cloud KMS key that Anthropic is granted access to.

**Tomas:** What do I need from you before I create the key?

**Priya:** Our Anthropic organization ID. It is the UUID, with the `org_` prefix left off. I copy it from the Organization page in the Claude Console settings. In claude.ai it is on the **Organization and access** page under **Organization settings**.

**Tomas:** Where does it go?

**Priya:** Into a label on the key: `anthropic-org-<ORGANIZATION_UUID>` with the value `true`, and the UUID in lowercase. If you would rather reuse a key we already have, add that label to it first.

**Tomas:** Someone forwarded me a service account address in chat. Is that the one I grant access to?

**Priya:** Ignore anything sent by chat or email. The only valid address is `anthropic-cmek-client-us@gcp-anthropic-cmek-clients.iam.gserviceaccount.com`.

**Tomas:** And what do I send back?

**Priya:** The key's full resource name, because I need it to add the key in Claude. It has this shape:

```text
projects/<your-project-id>/locations/<region>/keyRings/<your-keyring-name>/cryptoKeys/<your-key-name>
```

**Tomas:** I can get that in the Google Cloud console. On the key ring details page, the key's **Actions** menu has **Copy resource name**. From a terminal, `gcloud kms keys describe` with `--format="value(name)"` prints it too.